# `client.beta.tunnels`: create, retrieve, list and archive (Anthropic Python SDK)

`client.beta.tunnels` is the beta resource for tunnels in the Anthropic Python SDK. Its `create(**params)` method calls POST /v1/tunnels, `retrieve(tunnel_id)` calls GET /v1/tunnels/{tunnel_id}, and `archive(tunnel_id)` calls POST /v1/tunnels/{tunnel_id}/archive. All three return a `BetaTunnel`. The `list(**params)` method calls GET /v1/tunnels and returns a `SyncPageCursor[BetaTunnel]`. Below, `client` is the SDK client and `params` is a dictionary of request parameters.

```python
created = client.beta.tunnels.create(**params)
fetched = client.beta.tunnels.retrieve(tunnel_id)
page = client.beta.tunnels.list(**params)
archived = client.beta.tunnels.archive(tunnel_id)
```